The risk tier assessment and the review checklist are the two tools for vetting a specific Agent Skill before an enterprise approves its deployment. A Skill is a directory holding `SKILL.md` plus any referenced markdown files, scripts or resources. The assessment rates risk indicators found in the Skill as High or Medium concern, and the checklist lists the steps a reviewer completes. Neither tool answers the separate question of whether Skills are safe in general, which is a matter of platform-level security.